# Design note: a batch report generator on Claude Sonnet 5.6

**Context.** A service produces long reports through batch requests. It is moving from Claude Sonnet 4.6 to Claude Sonnet 5.6, and it uses the advisor tool, a beta feature in which the request names a model that supplies advice.

**Output size.** The current requests send the `output-300k-2026-03-24` beta header. That header does nothing to increase the output limit of Claude Sonnet 5.6. Each request will therefore set `max_tokens` to 128,000 or lower, and a report that needs more output will be divided across several requests.

**Validation before submission.** An oversized `max_tokens` doesn't block batch creation. The API creates the batch, and every request above the limit then comes back with an `errored` result. Successful creation doesn't prove that this setting is valid, so the service will check the value itself before submitting.

**Advisor choice.** The service names Claude Opus 4.8 as its advisor today, which Claude Sonnet 5.6 rejects with a 400 error. Claude Sonnet 5.5 would be rejected as well. The permitted choices are:

- Claude Opus 5.6, Claude Opus 5.5 and Claude Opus 5
- Claude Fable 5.2, Claude Fable 5.1 and Claude Fable 5
- Claude Mythos 5.2, Claude Mythos 5.1 and Claude Mythos 5
- Claude Sonnet 5.6

The service will use Claude Opus 5.6.

**Handling the advice.** With Claude Sonnet 5.6, advice is returned in encrypted form inside an `advisor_redacted_result` block. Application code has no way to read it. A proposed feature that would print the advisor's comments in a report appendix is dropped, and no logic may branch on the advice text.